**What attendees do and what they leave with in Claude Code Level 1**

Anthropic describes its workshop "Claude Code, Level 1: From Ticket to Pull Request" in two ways: by the activities in the session and by what attendees have when it ends. Several of the takeaways line up with a specific activity.

| Takeaway, according to Anthropic | Activity in the workshop |
|---|---|
| A CLAUDE.md the attendee wrote | After cloning the repo and having Claude Code map it, the attendee sets up a CLAUDE.md with the team's standards. This step is called "set the context first." |
| A skill the attendee wrote | The attendee's first skill teaches Claude Code the team's pull request format, and the pull request is opened with that skill. |
| A review subagent | In the "put checks in place" step, the attendee builds a subagent that reviews against their standards. |
| A hook that blocks a bad push | The attendee adds this hook in the same checks step. |

The checks step has a third part alongside the subagent and the hook, which is running `/code-review`.

One takeaway spans the whole session: a ticket taken from first read to a reviewed pull request with Claude Code. Two others concern what comes afterward. Anthropic says attendees leave with the first thing to run on their own repo right after the session, and with a clear path to Level 2.